Nadia has just reworked her school timetable server so that rejected input comes back inside the tool's reply. Now she wonders whether every failure should go that way, including a request for a tool her server does not have.

Under the specification text in Model Context Protocol (MCP) proposal SEP-1303 (created 2025-08-05, Final), tools use two error reporting mechanisms. The first, Protocol Errors, are standard JSON-RPC errors for issues like unknown tools and server errors. The second, Tool Execution Errors, are reported in tool results with `isError: true`.

A `tools/call` naming an unknown tool therefore still gets a Protocol Error from Nadia's server, and so does a server error. The MCP client catches these at the application level. Invalid arguments no longer belong in that group under the proposal. SEP-1303 is a historical record, and the current MCP specification holds the authoritative requirements.